**Code review: session tool runner setup for Claude Managed Agents (Go SDK, beta sessions API)**

The change under review adds the session tool runner, which executes an agent's custom tool calls on the client. The submitted code reads:

```go
go followSession(ctx)

runner := client.Beta.Sessions.Events.NewToolRunner(ctx, session.ID, anthropic.SessionToolRunnerOptions{
    Tools: []anthropic.BetaTool{runTests},
})
defer runner.Close()
for _, err := range runner.All() {
    if err != nil {
        panic(err)
    }
}
```

`followSession` is the author's event loop and `runTests` is the custom tool.

**Link the lifetimes.** Nothing here stops the runner when the loop returns. Derive a cancellable context and pass `runCtx` to `NewToolRunner` in place of `ctx`:

```go
runCtx, stop := context.WithCancel(ctx)
go func() {
    defer stop()
    followSession(runCtx)
}()
```

**Mind the loop after that fix.** Its return now stops the runner. So `followSession`, which also sends the `user.message`, must keep reconnecting until the turn has finished.

**Filter the error.** The range over `runner.All()` panics on session termination, which should be ignored. Use this condition, so that only other errors are failures:

```go
if err != nil && !errors.Is(err, anthropic.ErrSessionTerminated) {
    panic(err)
}
```

**Verify the tool.** Confirm that `runTests` comes from `toolrunner.NewBetaToolFromJSONSchema` and that its name matches the name defined on the agent.

**Update the dependency.** Move `github.com/anthropics/anthropic-sdk-go/v2` to the latest release before merging, because older runners can run a call that was denied.